`GitHub:create_issue` has two halves. `GitHub`, before the colon, is the name of an MCP (Model Context Protocol) server, and `create_issue`, after it, is a tool inside that server. `BigQuery:bigquery_schema` splits the same way, into the server `BigQuery` and the tool `bigquery_schema`. In the instructions of an Agent Skill for Claude, these fully qualified references appear in ordinary sentences:

```markdown
Use the BigQuery:bigquery_schema tool to retrieve table schemas.
Use the GitHub:create_issue tool to create issues.
```